Halfway through editing settings for a school-newsletter drafting app, an administrator tries to take a finished pilot participant off the tester list, and the Claude Console won't allow it.

The block comes from the pending edits. For a Linked billing app on Claude Platform (beta), the Console doesn't let you remove a saved test user while the **Settings** tab has unsaved changes. The sequence is:

1. Click **Save changes** to keep the edits, or **Discard** to drop them.
2. Remove the person's address from the **Test users** list.
3. Click **Remove** when the Console asks.

No further **Save changes** click is needed after that. Before confirming, the administrator should remember that removing a test user ends every connection to the app that the person approved.